A real estate agent named Devon has a crowded week ahead: new people to record after an open house, prospective buyers to follow up with, a property to get ready for market and an outreach effort to start. His records are in Cloze, and he asks whether one connection could cover such different jobs.

The Cloze MCP listing in the Claude Marketplace names all four kinds of work. It says: "Whether you’re creating contacts, managing leads, prepping a listing, or launching a campaign - you can do it all via the Cloze MCP Server." The Cloze MCP Server is the component that, by the listing's account, lets users securely access their Cloze data and take action. Devon can connect it by choosing "Add to Claude" on the Cloze MCP page.